When an offer is signed at a construction-estimating software shop, an HR tool fires an event. Lena wants that event to give the new engineer a way into the company's Claude Console organization, and to log the date by which the person must respond.

The Admin API's invite call fits. In the Python SDK it takes an email address and a role, and it returns an invite with `id`, `email`, `status` and `expires_at`:

```python
client = anthropic.Anthropic()

invite = client.organization.invites.create(email="user@example.com", role="developer")

print(f"status: {invite.status}")
print(f"expires_at: {invite.expires_at}")
```

The credential matters here. Inviting a member counts as a sensitive action, so by default a Claude Console organization accepts only an access token with the `org:admin` scope for it. Lena sets that token in `ANTHROPIC_AUTH_TOKEN` and unsets `ANTHROPIC_API_KEY`. For a non-interactive job like hers, the token is minted with Workload Identity Federation rather than an interactive login.